Thousands of short product descriptions pass through a pet supply marketplace's tagging agent, which runs on Claude Models on Google Cloud (Anthropic managed). The codebase uses only Claude Haiku and Claude Fable models. The developer wants the agent to get an occasional course correction from a stronger model and asks whether those two families are supported for that here.

Both are listed for the advisor tool, which lets a faster, lower-cost executor model consult a higher-intelligence advisor model mid-generation. On this platform the tool is in beta through the Messages API. The supported Fable models are Claude Fable 5.2, Claude Fable 5.1 and Claude Fable 5. The supported Haiku models are Claude Haiku 5.5 and Claude Haiku 4.5.

To enable it, he puts a tool of type `advisor_20260301`, with the advisor model, in the request's `tools` and sends the beta header `advisor-tool-2026-03-01`.